An IT administrator at a logistics firm holds an Admin API key for his Claude API organization. He wants to see how federated sign-in for the firm's automated jobs is configured, and he wonders whether the key he already has is enough.

It is not. In the Claude API, every Federation endpoint requires an OAuth access token with the `org:admin` scope, and Admin API keys are not accepted. These endpoints manage workload identity federation (WIF), and the requirement covers all three groups: federation issuers, federation rules and federation rule workspaces. Read-only calls are included, so even `GET /v1/organizations/federation_rules` needs the OAuth token.

He can get a suitable token by running this command:

```
ant auth login --scope org:admin
```

A workload identity federation rule is the other way to obtain a token with the `org:admin` scope.